**Q: I supervise a law school clinic and I'm about to run the setup for Anthropic's legal-clinic plugin. What paperwork should I have ready?**

The setup is the `cold-start-interview` skill in the legal-clinic plugin, part of the anthropics/claude-for-legal repository. Part 4 of that interview, called seed documents, is budgeted at 3-4 minutes. In it, the skill has Claude ask the supervising professor for three things, as many as the professor has:

1. The clinic handbook or procedures doc, meaning whatever students receive on day one.
2. Filing guides and local court rules.
3. The intake form, plus a scrubbed example case file if one exists.

Each feeds another command. The handbook goes to `/ramp` onboarding, filing guides go to `/draft` formatting, and the intake form goes to `/client-intake`.